Two unfamiliar lines appear in the logs of a furniture maker's document fetcher:

```text
Invalid claude_gen_file_id format: 'claude_chat_01H5CWunD7RpVJ5bHa8RCkja'
Invalid claude_file_id format: 'claude_gen_file_01TbR8wAcCeFhJkLnPqStUvX'
```

Both are 400 `invalid_request_error` responses from the Compliance API on Claude Platform, and both mean that the ID in the path is not in a form the endpoint accepts. The first wording comes from the generated-file endpoints (`/v1/compliance/apps/chats/generated-files/*`), and the second comes from the file endpoints (`/v1/compliance/apps/chats/files/*`).

The developer checks routing first. The second line shows a `claude_gen_file_...` ID, which file endpoints reject; its content and metadata come from the generated-file endpoints. The first line shows a `claude_chat_...` value, while that endpoint expects an ID from a message's `generated_files` array. When the endpoint was already the right one, the ID was truncated or altered, and the fix is to copy it again from the response that returned it.